**Describing an SSH connection for Code in Claude Desktop on 3P**

To describe a shared SSH connection in Claude Desktop on 3P (third-party), give its menu label in `name`, its destination (host, user@host or a `~/.ssh/config` alias) in `sshHost`, and a list-unique identifier in `id`. All three are mandatory, and a matching ID in the user's Claude Code user settings replaces the administrator's entry. Optionally, a port from 1 to 65535 goes in `sshPort`, a private key path on the user's device in `sshIdentityFile`, and the starting folder on the host (beginning with `/` or `~/`) in `startDirectory`. Each such object is one `sshConfigs` entry.

```json
{
  "id": "dev",
  "name": "Dev host",
  "sshHost": "alice@dev.corp.example.com",
  "sshPort": 2222,
  "startDirectory": "~/projects"
}
```